**The Members dropdown in Claude Tag settings**

The **Members** dropdown is an earlier three-option control that the Claude Tag **Access** group shows in place of the access toggle while the organization's stored choice matches neither toggle state. Two cases cause this: an Enterprise organization that previously chose **Open to any organization member**, now marked deprecated, and a Team organization still restricted by role from an earlier Enterprise plan. After a switch to one of the toggle's two states, the toggle replaces the dropdown and the deprecated option is no longer offered.